Two operations leads compare notes over lunch. One runs a design studio whose Claude organization added its Microsoft link last week; the other's logistics company added it long ago. Both want to know whether Claude can already send email or edit files for their staff.

The answer depends on the write tools of the Microsoft 365 connector, which let Claude change content for members, for example by sending email or editing files. In Team and Enterprise organizations that first added the connector after November 9, 2026, write tools are on by default. An organization that added it earlier may already have some or all of them on, so its Owner should look rather than assume: open **Organization settings > Connectors**, open the **Microsoft 365** row's menu, select **See details**, and review each tool's setting.